# Timeline: From Delivered Audit to Quarterly Plan

The `/seo-audit` skill in Anthropic's marketing plugin (anthropics/knowledge-work-plugins on GitHub) arranges its SEO (search engine optimization) recommendations along a schedule.

**On delivery.** The skill tells Claude to begin with an executive summary of 3-5 sentences. It identifies the site's biggest strength, picks the top 3 priorities with the most impact, and rates the site as having a strong foundation, needing work, or having critical issues.

**Right after the audit is presented.** Claude is instructed to ask "Would you like me to:" and list five options:

- "Draft content briefs for the top keyword opportunities?"
- "Create optimized title tags and meta descriptions for your key pages?"
- "Build a content calendar based on the gap analysis?"
- "Dive deeper into any specific section of the audit?"
- "Run this same analysis for a different competitor or domain?"

**This week.** The first category of the prioritized action plan is Quick Wins, actions with immediate impact that take under 2 hours. Typical ones are fixing title tags, adding meta descriptions, fixing broken links, and adding alt text.

**This quarter.** Strategic Investments make up the second category. These require more effort but drive long-term growth. The skill's examples are building a topic cluster, creating a pillar page, launching a link-building campaign, and overhauling site structure.

**In both periods.** Whichever category an item falls in, it carries the same details: a specific and concrete description of what to do, an expected impact of high, medium, or low, an effort estimate, and dependencies where any exist.